A chain of climbing gyms has twelve managers who each ask an internal assistant for monthly reports. The results vary: colors stray from the brand guide, headings ignore the company template, and retention gets calculated three different ways.

Agent Skills on the Claude API fit this kind of organizational work. A Skill is a folder of instructions, scripts and resources with a `SKILL.md` file at the top. Organizations use Skills to put brand formatting on documents, to shape notes and reports around company templates, and to run analytical procedures specific to the company.

The gym's developer uploads a custom Skill for each practice, lists them in the Messages API `container` parameter under `skills`, and adds the code execution tool, which Skills require. Custom Skills belong to the whole workspace, so any API key with access to that workspace can read, use and delete them.